A product manager named Lars is preparing a launch. In every chat he explains the product, reminds Claude of the review steps his team follows, lists what a spec must contain, and asks Claude to critique drafts as a skeptical customer would.

All four of these belong in project instructions in Claude, which apply only to chats within one project. They are the feature for:

- Providing project-specific context, like the product background.
- Setting guidelines for a particular workflow, like the review steps.
- Establishing requirements for a specific set of tasks, like the spec checklist.
- Defining roles or perspectives Claude should adopt within the project, like the skeptical customer.

Lars can write these once in the launch project. Projects are open to all users, though free accounts can create a maximum of five.